A user installing a Zoom App for the first time authorizes it in a web browser, so something has to bring them into the Zoom client afterward. There the client loads the frontend URL in its embedded browser, and the app becomes ready when the frontend runs `zoomSdk.config({...})`. According to the partner-built Zoom plugin in Anthropic's knowledge-work-plugins GitHub repository, the handoff is a redirect to a deeplink. Once the Web OAuth token exchange is done, the backend has to request that link, using the access token, from `/v2/zoomapp/deeplink`.